**`deployment/mcp-tunnel` and the gateway pod label**

`deployment/mcp-tunnel` is the Kubernetes deployment to watch after a change to a Claude Enterprise MCP tunnel, and `app.kubernetes.io/component=gateway` is the label that selects the pods to list afterward. The same pair of commands follows a deploy made with Helm, Argo CD or `kubectl apply`, in this order:

```bash
kubectl -n mcp-tunnel rollout status deployment/mcp-tunnel
kubectl -n mcp-tunnel get pods -l app.kubernetes.io/component=gateway
```

Under a different install name, that name replaces `mcp-tunnel`.